**Claude Code: `mods that run in the hooks worker are off for this session`**

```text
hooks: mods that run in the hooks worker are off for this session: it crashed 3 times
```

This line reports that the hooks worker, the single worker thread shared by installed mods, stopped three times and Claude Code could not trace the stops to one mod. With no single mod to blame, it unloaded every mod that isn't built in, and mods installed by your organization are not exempt. The line reaches the transcript in every interactive session. Run `/reload-plugins` to load the mods again.